A freelance web developer has found a collection of ready-made commands and agents for her terminal coding assistant and would like to add them without rebuilding each one by hand. Claude Code, Anthropic's agentic coding tool, gained a way to do this in version 2.0.12, which released the Plugin System. Plugins extend Claude Code with custom commands, agents, hooks and MCP servers, and they come from marketplaces.

Version 2.0.12 shipped these commands for working with plugins:

```
/plugin marketplace
/plugin install
/plugin enable/disable
/plugin validate
```

The first three are the management commands, so she can work with marketplaces, install a plugin, and switch it on or off. Should she later build a plugin herself, `/plugin validate` checks its structure and configuration. The plugin documentation is at https://code.claude.com/docs/en/plugins.